**Q: I'd like the compaction summary returned as JSON. Can I set `output_config.format`, or force a tool with `tool_choice`?**

Neither is accepted. A request for on-demand compaction (Claude API beta, header `compact-2026-09-04`) returns a single `compaction` block holding readable summary text and a signature. Output controls would have no effect on that summarization call, and the API rejects them. Omit these three:

- `stop_sequences`
- `output_config.format` (`output_config.format_` in Ruby)
- `tool_choice` of type `any` or `tool`

One more field has to go, for a different reason: `context_management` and on-demand compaction can't be combined on one request. If your code builds every call from shared settings, strip all four before adding `compaction: {"type": "summarize"}`.